A Sign in with Claude (beta) ID token whose header `kid` and `alg` values, naming its signing key and algorithm, match none of the app's fetched keys isn't rejected right away. The app first requests the keys again from the `jwks_uri` in the discovery document, and rejects the token when that fresh set has no match either. The refetch is needed because the signing keys rotate.